**Q: One feature of my Claude app has been stuck at the same eval score for three rounds. I assume the prompt needs more detail and examples?**

That assumption is the trap. When a feature hasn't moved in three rounds of hill-climbing (change, re-run the eval, compare), adding more content is a mistake until you know where the failure comes from. Ask which of these it is:

- **The grader's:** the scoring is at fault.
- **The harness's:** the code that runs the eval is causing the failures.
- **Structural:** the problem lies in something that more prompt text doesn't reach.

Settle that question before writing anything further for the feature. Otherwise you are grinding content against a wall that content may not be able to move.